**`cannot_start` on an SSH host that has the sandbox dependencies**

`cannot_start` is the `reason` that Claude Desktop gives when the sandbox on an SSH remote host is turned on but isn't running. Missing dependencies aren't its only cause. A host that has Claude Code's sandbox dependencies can still report it, for example a host on Ubuntu 24.04 without an AppArmor profile for bubblewrap.